Priya built an Agent Skill that analyzes her finance team's spreadsheets, and her test prompts all read like "analyze a spreadsheet." The skill fired on every one, yet colleagues complained that it stayed silent on their actual requests.

Her trigger eval queries, the labeled prompts used to check whether a skill's `description` activates it, were too clean. Real user prompts carry context that generic test queries lack, so eval queries for an Agent Skill should include:

- File paths, such as `~/Downloads/report_final_v2.xlsx`
- Personal context, such as "my manager asked me to..."
- Specific details: column names, company names, data values
- Casual language, abbreviations and occasional typos

A better query for Priya would be: "my manager asked me to pull totals from ~/Downloads/report_final_v2.xlsx, revenue is col C, can u chart it."